**Picking up a deployment workflow that was interrupted**

After a slash-command workflow in Claude Code stops partway, the user can be offered three ways forward: resume from the last step, restart from the beginning, or abort and clean up. Before asking, the resume command reads the saved state file through the reference `@.claude/plugin-name-workflow.local.md` and reports when the workflow started, which environment it targeted and which step finished last. Its frontmatter allows the Read tool:

```markdown
---
description: Resume deployment workflow
allowed-tools: Read
---
```

Anthropic's plugin-dev plugin documents this design as Workflow Recovery in the advanced-workflows reference of its command-development skill.